**We'd like a chat panel in our DevExpress WinForms app. I heard the Dx Winforms skill for that handles Ollama as well as OpenAI. Is that right?**

That is right. The devexpress-winforms-ai-chat skill, included in DevExpress's Dx Winforms plugin in the Claude marketplace, is an AI agent skill for the DevExpress WinForms AIChatControl. Its coverage of AI client registration names three options: OpenAI, Azure OpenAI and Ollama. Beyond registration, the skill also deals with NuGet setup, the project SDK change, adding the AIChatControl to a form, and streaming.